Setting effort to `low` on Claude Opus 5.5, one level under its `medium` default, reduces thinking, tool calling and self-verification and shortens the typical task. Anthropic measured the change against `medium` on three benchmarks:

| Benchmark | Time for a typical task | Score | Attempts per task |
| --- | --- | --- | --- |
| HLE | 30% less | 3.4 points lower | 3 |
| Internal physics problem set | 47% less | 14.0 points lower | 4 |
| DRACO | 84% less | 13.3 points lower | 3 |